The roadmap-update skill in Anthropic's Product Management plugin describes a healthy capacity allocation for most product teams in three parts. Planned features, the roadmap items that advance strategic goals, take 70%. Technical health, which covers tech debt, reliability, performance and developer experience, takes 20%. The remaining 10% is unplanned: a buffer for urgent issues, quick wins and requests from other teams. The skill says to adjust these ratios based on team context.